**Q: I've run plenty of scRNA-seq pipelines. Which specific tools does Anthropic's single-cell-rna-qc skill name for the steps that follow QC?**

It names tools or methods for three of them. For ambient RNA correction, the skill points to SoupX and CellBender. Doublet detection is paired with scDblFinder. For normalization, it lists log-normalization and scran. These appear in the list of typical downstream analysis steps in the single-cell-rna-qc skill, which is part of the bio-research plugin in Anthropic's knowledge-work-plugins GitHub repository. That list also includes feature selection and dimensionality reduction, and clustering and cell type annotation, with no tools named for those steps.